# Code review: auth changes in a sessionless MCP migration

The pull request moves an authenticated HTTP server for the Model Context Protocol (MCP) off `Mcp-Session-Id`, following SEP-2567 (created 2026-03-11, Final). State is now found by an explicit handle, `basket_id`, minted by `create_basket()`. The submitted logic, in pseudocode:

```text
add_item(basket_id, ...):
    basket = look up basket_id
    add the item to basket

start OAuth flow:
    store PKCE verifier under session ID
    state = session ID

keep map: session ID -> user
```

**Comment 1, `add_item`.** Possession of `basket_id` alone grants access here. On an authenticated server the handle should only identify the basket, with the request's auth context determining who may use it, the model that Google Doc IDs and GitHub PR numbers follow. Please validate `(handle, auth_context)` on every call; once that check exists, a leaked handle does no harm.

**Comment 2, "the session version never checked this."** It should have. The SEP pointed out that session IDs already acted as capabilities: the MCP Python SDK's stateful session manager routed by `Mcp-Session-Id` alone, without confirming that the authenticated identity matched whoever created the session, so any other authenticated principal holding a leaked ID could hijack it. The check applies equally to session IDs and handles.

**Comment 3, OAuth.** There is no session ID to put in `state` any more. Generate a nonce on the server, send that in `state`, and key the PKCE verifier on it.

**Comment 4, pinning map.** Remove it, provided every request is independently authenticated. Comments 3 and 4 are mostly mechanical edits, but auth code deserves a second look after the change.

**Note for the author.** Comment 1 reflects guidance, not a protocol requirement. MCP has no handle concept to enforce against, so the protocol will not catch a missing check.